`prefix_diff.py` is a script for diagnosing preserved-thinking prefix breaks on the Claude API, the failures that occur when the conversation before a replayed `thinking` block has changed. It names each break with the same `pattern` word as the API's diagnosis header, accompanied by a `kind`, such as `system_rerendered` with `system_changed`. It adds an attribution line stating what changed, for example `system[i] changed at char N`. Its `--scan` option reports heuristic leads to the code that likely causes the break.